On a community forum, a volunteer moderator sees a post asking how to change the look of a Zoom meeting embedded in a web page. The poster says only that it is "the web version," and the moderator is tempted to answer right away.

The Meeting SDK triage intake in the Zoom plugin, a partner-built Claude plugin in the anthropics/knowledge-work-plugins repository, says to ask one thing explicitly: whether the developer is using Client View or Component View. These two web views of the Zoom Meeting SDK have different APIs and different customization limitations, so "web" alone doesn't identify the setup.

The moderator can make the question easy to answer by naming the code. Client View, loaded from a CDN, uses `ZoomMtg.*` with callbacks. Component View, from npm, uses `ZoomMtgEmbedded.createClient()` with promises.